The Claude Enterprise security center compares an organization's Claude settings with Anthropic's recommended configuration. Anthropic described this comparison in its December 16, 2026 Claude changelog entry, which also announced that the security center had started showing the security controls for Claude for Microsoft 365, meaning Claude in Excel, Word, PowerPoint, and Outlook.